**Q: Our NetSuite item records already have reorder points that somebody set. Does the inventory-planner skill rely on them or compute its own?**

A: It computes its own and keeps the stored ones for comparison. In Anthropic's Small Business plugin, the inventory-planner skill describes NetSuite as the ERP path for the top end. NetSuite item records carry cost, preferred vendor, lead time and reorder points already set by someone. The skill's instruction is to "use the existing reorder points as context, not as truth," on the grounds that they are frequently years stale. It also regards pointing out where the computed number diverges from the stored one as useful to the owner.